Before a session can start in Claude Managed Agents (beta), you describe the sandbox its agent will run in. One option is a self-hosted sandbox on your own infrastructure, and the other is a cloud sandbox. For the cloud option, the description has a unique label such as `data-analysis` or `api-access` that tells it apart from other environments, plus a `config` whose `type` is `cloud`, which may also hold `networking` and `packages`. In the Python SDK you submit both through `client.beta.environments.create(name=..., config={"type": "cloud", ...})`.